Trying again with fixed arguments, asking the user a question, or describing why the task can't be done as requested: these are the responses open to Claude after a tool fails, as in the Claude API calendar example that runs on `claude-opus-5-6`. Each one depends on Claude reading the error message, so the application has to send that message back and not crash. It goes in the `content` of the `tool_result` block (the block that returns tool output), with `is_error: true` set on the same block.